Sofia, a QA engineer, had Claude Code run test suites that printed long logs. Outputs of around 70,000 characters ate into the conversation's room, so she had taken to trimming logs by hand before letting Claude see them.

A change in Claude Code 2.1.51 (February 24, 2026) applied directly to her case. Tool results, meaning the output returned when Claude uses a tool such as a shell command, were persisted to disk once they exceeded 50K characters. Before that release the threshold was 100K. A 70K log fell under the old limit, but it was over the new one and so went to disk. Anthropic described the effect as reduced context window usage and improved conversation longevity. To check that her install included the lower threshold, Sofia ran `claude --version` and looked for 2.1.51 or later.